`manifest_version`, along with `display_name`, `description`, `release_notes`, and `components`, is a plugin version field that the Claude Enterprise Plugins API returns as `null` while the organization's customer-managed encryption key is unavailable. The blanks can cover every plugin and every version in one response. A `null` in these fields therefore does not establish that the plugin declared no value. When all five are empty across a whole response, the client should treat an unavailable key as a possible cause.